**The setting behind `/loop` and scheduled work in Claude for Government**

Scheduling in Claude Code, including `/loop`, and work that Claude runs on a schedule in Claude Desktop share one switch in Claude for Government. Disabling it removes scheduling from Claude Code as well as from Claude Desktop 2.110.0 or later, while older desktop versions ignore it. Administrators find it under **Product availability** on the **Config** page as **Scheduled tasks**, with a default of on.